A shift-scheduling tool for bakeries lets managers pick a Claude model from a dropdown. One curl template serves every choice and says nothing about reasoning. The developer asks whether all the options behave alike.

They do not, because a Messages API request without the `thinking` field means different things per model. On Claude Opus 5, Claude Opus 5.5, Claude Opus 5.6 and Claude Sonnet 5.6, omitting it runs adaptive thinking, the same as sending `{"type": "adaptive"}`. On Claude Opus 4.8 and Claude Opus 4.7, omitting it means no thinking at all.

Adaptive thinking is the extended-thinking mode to use on Opus 4.6+ and Sonnet 4.6+. To have all six models think, the template can request it explicitly:

```json
"thinking": {"type": "adaptive"}
```

That line turns thinking on for Opus 4.8 and 4.7 and changes nothing for the other four.